Runway Creative is an AI platform for generating and editing video, images and audio. It works from material the user already has, namely their own footage, product shots and brand assets. Runway's listing on the Claude Marketplace describes it as a creative AI platform and says that it is used by more than 65 million creators.